Oskar, who administers cloud accounts for a regional newspaper, ran a destroy on the bucket his organization had registered with Anthropic. The delete was refused, so he assumes that nothing changed and that he can simply keep the registration.

That assumption can be wrong for storage in the `draining` status. The `anthropic_beta_external_storage` resource of the Anthropic Terraform provider (public beta) manages External Storage, a bucket in the organization's own cloud account that receives inference data from Anthropic. On `draining` storage, a refused delete can start a removal that cannot be undone. Oskar can tell from the read-only attribute `status.draining.removal_started`: it is true once that removal has begun. If it reads true, there is no way back for this storage, and running another destroy finishes the removal.